**Q: I've got a pile of IDs in my logs from Managed Agents deployments and can't tell what's what. Is there a pattern? Also, is `agent` just an ID string?**

The prefixes help. In the Claude API's example deployment object for Managed Agents (beta), each kind of ID starts differently:

| Prefix | Identifies | Field |
|---|---|---|
| `depl_` | the deployment | `id` |
| `agent_` | the agent | `agent.id` |
| `env_` | the environment | `environment_id` |
| `vlt_` | a vault | `vault_ids` |

As for `agent`, it is an object and not a bare string. It holds the agent's ID, a type, and a version number:

```json
"agent": {
  "id": "agent_011CZkYpogX7uDKUyvBTophP",
  "type": "agent",
  "version": 1
}
```

`vault_ids` is an array, so read it as a list.